How early should the backup fire? A developer of a stock-photo captioning service on the Claude API plans to start a second attempt when the first is late, and must tell the finance lead what it will cost.

This is a hedged request: a second attempt begun at a deadline, with the first finisher kept. Each task that reaches the deadline pays for a second attempt, so the extra cost grows with the share of tasks that get there. A deadline at the median caption time doubles up about half of the requests, while one that only the slowest 2% pass doubles up just those. Recorded timings show the share for any candidate deadline.

Cancelling the slower attempt once the other finishes reduces the charge. Captioning is safe to run twice, which hedging requires, as long as only one caption gets saved.